**Changing a non-UTF-8 file in Claude Code without re-encoding it**

Suppose a text file has to stay in Windows-1252, and Claude Code has refused an Edit, Write, or NotebookEdit call with `File is not valid UTF-8`. Let Claude apply the change through the shell, using a command that handles the file's existing encoding for both reading and writing and leaves the remaining bytes alone. Suitable choices are `iconv` or PowerShell `Get-Content`/`Set-Content -Encoding`. If the trouble is damaged UTF-8, a byte-level command like `LC_ALL=C sed` fits.